One plugin on Amara's machine stays on an old release while the others update. She is a data engineer using local Code sessions in Claude Desktop on third-party (3P), and `github.com` opens fine in her browser over HTTPS.

The marketplace lists that plugin only by a GitHub `owner/repo` name, with no `https://` or `git@` address. With automatic plugin updates, such a plugin updates only over SSH, so HTTPS access to GitHub isn't enough. Two things are required: the perimeter firewall must allow port 22 to `github.com`, and the device must have SSH set up for GitHub.

Amara asks the network team for the port 22 rule and sets up SSH for GitHub on her laptop. While the host is blocked, her sessions still start, and the plugin that Claude Code can't fetch stays at its installed version.